Rohan maintains a tool that sends circuit-board photographs to Claude for inspection. He wants to control resizing himself, with his own image library, and would rather see a failed request than have a picture quietly shrunk on its way to the model.

On an image content block in the Claude Messages API, he can set the `oversized_image` transformation to `"error"`:

```json
{
  "type": "image",
  "source": {"type": "file", "file_id": "<file id>"},
  "transformations": {"oversized_image": "error"}
}
```

If the image exceeds the model's maximum image size, the server now rejects the request with a 400 error. The error names the image's dimensions and the largest dimensions that fit, which gives Rohan the numbers he needs to scale the photo deliberately and resend it. The default, `"downsize"`, would scale the image down without telling him; with `"error"`, his image is never silently scaled down.